Artifacts is a Claude feature for creating and iterating on documents, code, analyses and visualizations within conversations. An Artifact can be exported, and it can also be shared. For organizations on Claude Enterprise, Artifacts is one of the key features that users should understand, and it is taught together with Projects as a core feature in introductory all-staff workshops.